**Lesson format in AI Fluency for Scientists**

AI Fluency for Scientists (beta) on Claude Academy is divided into short lessons. Each one takes between 2 and 7 minutes to complete. Most of the lessons are hands-on exercises that the learner carries out in Claude, so the larger part of the course is practice with the tool itself.